An observability bill climbed after Kwame's platform team started receiving Claude's server-side timing data for every request. He wants fewer of those records.

The control is the OpenTelemetry sampler in his own application, the component that decides which traces to keep. The Claude SDK sends a `traceparent` header with each request, and that header includes a sampled bit. When his sampler drops a trace, the bit is off, and the Claude API emits no spans for that request to the Console telemetry destination. Lowering his sampling rate therefore lowers API span volume too.

Two consequences matter. A request with no `traceparent` at all still produces API spans, in a new trace. Unsampled traces also leave gaps, so spans cannot serve for billing. API spans are in beta and exist on the Claude API only.